**Who is Claude Academy's context course actually for?**

It is meant for developers whose requests are growing toward the limit of Claude's context window, the space that holds the documents, search results and conversation turns you send. Two situations are typical. In one, an app sends Claude more and more files. In the other, an agent's conversations keep getting longer. Both push the token count up, since a long PDF takes up many tokens and each turn of a growing conversation adds more.

If either sounds like your project, the Claude Academy course on giving Claude the right context fits you. It expects that you have already made a first request, and its lessons use the Messages API with Python code that you only need to read.